# Design note: bulk summarization with Claude Haiku 5.5 and the Batch API

**Context.** A nightly job summarizes 1,000 long reports on the first-party Claude API, and nobody waits on individual results. The Batch API fits, since it processes large request volumes asynchronously and takes 50 percent off both input and output tokens.

**Prompt length.** Claude Haiku 5.5 has two batch prices, given here in USD per million tokens:

| Prompt length | Batch input | Batch output |
| --- | --- | --- |
| Up to 100,000 tokens | $0.05 | $0.25 |
| Over 100,000 tokens | $0.25 | $1.25 |

Each request is priced on its own. With 1,000 output tokens per request, 80,000-token prompts cost $4.00 for input plus $0.25 for output, or $4.25 for the job. At 120,000 tokens per prompt, the job costs $30.00 plus $1.25, or $31.25. For comparison, the batch price for Claude Haiku 4.5 is $0.50 / $2.50, and for Claude Sonnet 5.6 it is $1 / $5.

**Caching.** Prompt caching reuses a previously processed part of the prompt, here the shared instructions. Its multipliers stack with the batch discount. Caching does not move a request below the threshold, because Claude Haiku 5.5 counts cache reads and cache writes toward prompt length.

**Routing.** The job keeps default global routing at standard pricing. Setting `inference_geo: "us"` for US-only inference would multiply all token prices by 1.1, including the higher tier, so the two totals would become $4.675 and $34.375.

**Decision.** The job keeps prompts at or below 100,000 tokens wherever the report allows it.